"CORS Error on Signature Endpoint" is a troubleshooting entry in the Video SDK web reference of the Zoom plugin in anthropics/knowledge-work-plugins. CORS is the browser's cross-origin resource sharing policy, and the signature is the value that a Zoom Video SDK client passes to `client.join(topic, signature, userName, password)`. The entry gives the cause as a frontend served over HTTPS calling a backend over HTTP, or a backend on a different origin.